A research manager notices that her staff hold back prototypes until they're polished. She's curious how the company behind Claude treats half-finished work.

Anthropic described its habit when announcing the Explore page, where people share artifacts, in December 2026. Someone posts something in Slack, often before it's done, and says why they made it. Others try it and ask how it works, and some go off and make their own. Anthropic says a lot of its projects get started this way. Its example is Claude Code, which was first a short demo that an engineer posted to get feedback.

Artifacts, which are things made by describing them to Claude, are part of what gets shared. The Anthropic team that builds artifacts runs its weekly meeting in one. Anthropic adds that seeing what someone in a similar job has made can give a person an idea for their own work.